**Can I explore `ant` from the terminal without opening a browser?**

*I'm on a remote box over SSH, and I can't remember the resource names or what `beta:sessions create` accepts.*

Yes, the `ant` CLI has built-in help at two levels. `ant --help` prints a local list of the Claude API resources that the CLI exposes. Appending `--help` to any subcommand shows that subcommand's flags and parameters:

```bash
ant --help
ant beta:sessions create --help
```

Commands follow a `resource action` pattern, and nested resources are joined with colons, as in `beta:sessions:events list`. Resources in beta, such as agents, sessions, deployments and environments, carry the `beta:` prefix, so look for them under that name.